**Finding the code that identifies a failed sign-in**

A support engineer's teammate tried to connect their MCP server on claude.ai yesterday, saw an error, and closed the tab. All that remains is a chat message saying "it didn't work," which gives nobody anything to trace.

claude.ai attaches a reference ID to these failures. When a connector's connection or sign-in fails, both the error message and the page URL include an ID that starts with `ofid_`. In the URL it looks like this:

```text
.../customize/connectors?step=start_error&flow_id=ofid_d32594c73257a651
```

To collect one, the engineer reproduces the failure by attempting the connection again, then copies the `ofid_` value from the error URL. In the example above, that value is `ofid_d32594c73257a651`. The ID goes into the report to Anthropic. It appears for connection and sign-in failures; a failed tool call on an already connected connector has none.